A veterinary clinic's office administrator has just uploaded an exported file of vendor payments. She wonders whether the result will differ from a direct pull, and whether she will repeat this chore every year. When the tax-season-organizer skill in Anthropic's small-business plugin processes an uploaded QuickBooks vendor CSV, it maps five columns: payee name, amount, date, payment method and EIN/SSN status. From there, the aggregation and threshold logic for the 1099 list is identical regardless of where the data came from. The CSV is only a fallback for when the connector returns totals with no payee breakdown. The skill always tries the live QuickBooks MCP connector first, so if that connector later exposes vendor payment records directly, the first step succeeds and the fallback is skipped with no change to the skill.